**What's the `baseline` folder for?**

*New to this. I saw a Claude eval writing into a directory named `baseline` and wondered why it's nested so deep.*

That is the default output location for an eval runner when no results layout exists yet: `.claude/hillclimb/<flow>/baseline/`, where `<flow>` stands for the flow being evaluated. The nesting leaves room for later runs. If you go on to run the hillclimb loop, it adds versioned directories as siblings of `baseline/` under the same parent:

```
.claude/hillclimb/<flow>/
  baseline/
  v1/
  v2/
```

This is a default for starting fresh. A project with an existing results layout can keep it, provided each case holds its full transcript, `usage`, cost and grade from one model call.